# Worked example: bundling a desktop extension in an org-plugins plugin

An IT team running Claude Desktop on 3P has a local search server packaged as `internal-search.mcpb`. Files ending in `.mcpb` or `.dxt` are desktop extensions, which bundle a local MCP server. The team wants to ship it through the system-wide `org-plugins/` directory.

**Version check.** Bundled extensions start from this directory in Claude Desktop 20.10192.0 or later. Devices on earlier releases won't start the file.

**Packaging.** The team places the file in the plugin's folder and names it in `.claude-plugin/plugin.json` by its path from that folder:

```json
{
  "name": "internal-search",
  "version": "1.0.0",
  "mcpServers": "./internal-search.mcpb"
}
```

A web address in that field would keep the file from starting. So would an extension that requires a setting from the user, such as an API key; this one requires none.

**Storage.** The server used to save its cache in its own folder. Claude Desktop unpacks the file again after each launch, so that data would be lost. Since the server runs as the user, the team moves its cache and logs to the user's home folder, outside `org-plugins/`.

**Policy check.** The fleet has `isLocalDevMcpEnabled` set to `false`. Claude Desktop starts a directory plugin's local servers despite that value, but servers in `.mcpb` and `.dxt` files are excluded from this behavior. A server declared with `command` in `.mcp.json` would be covered by it.

**Rollout.** The team creates the directory with admin-only write access, copies the folder with its MDM tool, and relaunches Claude Desktop. Users install the plugin from the **Plugins** page, because it isn't set to install automatically.